**`limit`, `page`, `next_page` and `prev_page` when listing sessions**

`limit` and `page` are query parameters of `GET /v1/sessions`, the paginated endpoint that lists Claude Managed Agents (beta) sessions. `limit` controls how many sessions a page holds, and `page` takes a cursor from an earlier response. The response supplies two cursors. `next_page` leads to the following page and is `null` once no results remain. `prev_page` leads to the preceding page and is `null` on the first page.